**`MAX_MCP_OUTPUT_TOKENS` (Claude Agent SDK)**

`MAX_MCP_OUTPUT_TOKENS` is an environment variable that changes the 25,000-token limit on MCP (Model Context Protocol) tool output in the Claude Agent SDK.

```bash
export MAX_MCP_OUTPUT_TOKENS=40000
```

A separate character limit still applies. Unless the tool declares the `anthropic/maxResultSizeChars` annotation, a successful text result longer than 50,000 characters is saved to a file regardless of the token limit.